`--type` is an optional flag on `ant beta:sessions:resources add` in v2 of the `ant` CLI, the version that uses Claude API version `2026-10-21`. The flag can only be `file` on that beta command, so v2 supplies the value automatically. Scripts that continue to pass it explicitly still run, which means no edit is required.

```bash
# Other arguments omitted; --type file may be kept or dropped in v2
ant beta:sessions:resources add --type file
```